**GCP region values for Claude Desktop on 3P**

The **GCP region** setting (`inferenceVertexRegion`) tells Claude Desktop on 3P where the organization's Claude models are deployed on Google Cloud's Agent Platform (formerly Vertex AI). It accepts a single region such as `us-east5`, the multi-region `eu` or `us`, or `global`. For the multi-regions and `global`, the app routes inference to a different endpoint host. Organizations that allowlist egress by hostname need to account for that host.